A contractor has joined a recipe-planning startup to try out and then release the feature that lets partner restaurants pay for their own Claude usage. Before starting, she asks the founder what access and groundwork she needs so she doesn't stall halfway.

The feature is a Linked billing app, part of the Claude Platform OAuth beta, which lets customer organizations link to the app and be charged for requests billed to them. Testing and publishing one has two prerequisites. The person doing the work needs the Admin role in the startup's organization, and the app must already be set up for Linked billing.

If the contractor holds some other role, the founder can either arrange for her to have the Admin role or have an existing admin do those steps. If the app's Linked billing setup isn't finished, that comes first.